**Q: My understanding was that the server-managed `env` block turns on OpenTelemetry for everything our org uses, Cowork included. Why is there no Cowork data?**

Cowork falls outside that block's reach. Cowork sessions don't receive server-managed settings, so `CLAUDE_CODE_ENABLE_TELEMETRY` and the `OTEL_*` variables you placed in the server-managed `env` block have no effect on their telemetry, and Cowork has to be configured separately. The block configures Claude Code, which fetches those settings at startup wherever they apply. Claude Tag sessions are a second exception: the server-managed route doesn't configure them either, and they get their telemetry settings from the cloud environment's own variables.